To keep the workspace list short, a developer of a gym-coaching app plans to recycle: when a fitness chain cancels, rename its workspace and hand it to the next chain that signs up with its own bucket.

Claude Platform doesn't allow the swap. A workspace with Enterprise Frontier Safeguards (EFS) is linked to one customer when it's created, either by setting `user_profile_id` in the Admin API create request or by selecting **Use this workspace exclusively for one of your customers** under **Create workspace** in the Claude Console. Nothing can change or remove that customer later.

Sending the new chain's traffic through the old workspace and user profile would deliver the new chain's safety data to the first chain's bucket and key. The developer instead onboards the new chain, waits for Anthropic to approve its user profile, registers its bucket, and creates a fresh workspace linked to that profile.